The `downloadable` field in a file's metadata decides whether the Claude Files API will return that file's content. It shows `"downloadable": true` for files that were created by skills or by the code execution tool, and only those files can be downloaded. A file that you uploaded yourself is not downloadable. It can be referenced by its `file_id` in Messages requests, but a request to download it returns a 400 error.